**Prompt evaluation**

Prompt evaluation is the automated testing of prompts. In Claude Academy's "Claude with Amazon Bedrock" course, it is the activity that leads into prompt engineering, which is the practice of improving a prompt to get more reliable, higher-quality outputs. Structuring a prompt with XML tags is one example of the prompt engineering practices that evaluation leads to.